`AnthropicGoogleCloud` (beta) replaces `AnthropicVertex` when Python code moves from Vertex AI to Claude Models on Google Cloud (Anthropic managed). Check data-location needs first: Vertex AI's regional and multi-region endpoints have no match, since the location stays `global`. Then complete first-time setup, grant `roles/claude.user`, swap the client, and set the project and workspace ID.

```python
from anthropic import AnthropicGoogleCloud

client = AnthropicGoogleCloud(project="my-project", workspace_id="wrkspc_...")
```

In older model IDs, the `@` before the date becomes a hyphen. US-only inference needs `inference_geo: "us"` on each request.